**Is Claude Opus 5.6 usable through the PHP Bedrock client?**

*We run Claude Opus 5.6 with the regular Anthropic client in PHP and want to shift that traffic to Bedrock via `MantleClient`. Just add the prefix and go?*

The prefix won't help in this case. `MantleClient`, the Anthropic PHP SDK's client for the Messages-API endpoint on Amazon Bedrock, doesn't offer Claude Opus 5.6. Three other models are absent from it too: Claude Sonnet 5.6, Claude Fable 5.2 and Claude Mythos 5.2.

To move to that client you need a different model, for example Claude Opus 5.5, whose Bedrock ID is `anthropic.claude-opus-5-5`. If the workload has to stay on Claude Opus 5.6, keep calling it as `claude-opus-5-6` through the standard `Anthropic\Client`.